Stopping OpenTelemetry deliveries to a Claude API telemetry destination leaves a gap at that destination: whatever spans are produced during the stop never arrive there afterward. Sending the stop request to a destination that is off already doesn't alter its existing `reason`. The stop is made with `POST /v1/organizations/telemetry_destinations/{destination_id}`, setting the `state` body field to an object whose `type` is `"disabled"`.

```json
{"state": {"type": "disabled"}}
```